For a personal task that draws on your own data, message Claude Tag (Claude inside Slack) in a one-to-one direct message. There Claude works through the connectors on your claude.ai account instead of a channel's admin-set connections, using the same underlying engine that channels get. Because the access is yours, the work carries your name. One thing does not: a pull request opened from the DM is still authored by the Claude GitHub App.